**A router that keeps changing the settings**

Lucía's research assistant tries to be clever. Within one long session it drops effort for easy questions, swaps to another model for summaries, and trims the tool list when a tool seems irrelevant. The session carries a very large prompt, and the supposedly quick turns often start slowly.

Her router is working against prompt caching, the Claude API feature that stores the repeated start of a prompt so later calls skip reprocessing it. Changing the tools, the thinking configuration, the effort or the model between requests invalidates some or all of the cache.

For calls meant to share a cache, she should pick one model, one tool list, one thinking configuration and one effort level, and keep them fixed. She can compare `usage.cache_read_input_tokens` in the responses before and after the change to see whether the cache is being read.